The Ledger Reconciliation report in TRES Finance (API type `RECONCILIATION_LEDGER`) is an Excel export with 7 tabs. As listed in the report catalog of the tres-report-advisor skill, from the TRES Finance plugin for Claude Code, they are Summary, Inventory Reconciliation, Running Token Reconciliation, Running Fiat Reconciliation, Historical Token Reconciliation, Historical Fiat Reconciliation and Roll Forward Reconciliation.